**`tasks/result` serves two purposes**

`tasks/result` is called twice in the persistent workflow of Model Context Protocol proposal SEP-2322 (Multi Round-Trip Requests, created 2026-02-03). While the Task is `input_required`, it returns the input requests. After the client sends `tasks/input_response` and polls `tasks/get` until the status is `completed`, a second call returns the final content:

```json
{
  "id": 6,
  "jsonrpc": "2.0",
  "method": "tasks/result",
  "params": {
    "taskId": "echo_dc792e24-01b5-4c0a-abcb-0559848ca3c5"
  }
}
```

SEP-2322 has Final status and stands as a historical record, with the current MCP specification as the authority for requirements.